**Q: Code execution and the Files API: GA or beta?**

They differ. According to the README for the Building blocks workshop in Anthropic's `anthropics/cwc-workshops` repository, code execution on the Claude developer platform is generally available, while the Files API is in beta under the identifier `files-api-2025-04-14`.

The workshop's first program, `01_code_execution.py`, uses the two together: it uploads a CSV, mounts it in Anthropic's sandbox, and has Claude write analysis code that Anthropic runs. That demo therefore pairs one generally available feature with one beta feature. The workshop materials are not maintained, so these statuses are the ones the README records.